Applying the change is the step that follows any edit to a setting on a running MCP tunnel stack install in Claude Enterprise. Editing `values.yaml` (Helm) or `config/mcp-proxy.yaml` (Docker Compose) is only the first half of the job, and the new setting takes effect once the change is applied. The configuration instructions are written mostly for Helm and Docker Compose. An install deployed with Argo CD or `kubectl apply` uses the Helm instructions, except where an instruction names Argo CD or `kubectl apply` specifically.